During long refactoring sessions, Tomás keeps retyping the same reminder before his conversation gets condensed: keep the list of unfinished database migrations. He can hand that chore to a Claude Code PreCompact hook, which runs right before a compact operation. If the hook exits 0 and doesn't block, Claude Code treats what it printed to stdout as instructions for the compaction summary.

```json
{
  "hooks": {
    "PreCompact": [
      {
        "matcher": "auto",
        "hooks": [
          {
            "type": "command",
            "command": "echo 'Keep the list of unfinished migrations in the summary.'"
          }
        ]
      }
    ]
  }
}
```

The `auto` matcher covers automatic compaction; `manual` covers `/compact`. Each hook's stdout should be shorter than 10,000 characters. Claude Code truncates anything beyond that cap and adds a marker, so dumping a large notes file would lose its tail end. Exiting with code 2 blocks the compaction instead.